The agents in a Claude Managed Agents (beta) dynamic workflow run don't know the current date or time. A system prompt line can have the workflow provide it:

```text
Take the current time inside the workflow and give the date and time to every agent.
```

Today the workflow can read the clock, in UTC, although the API doesn't promise this. The line therefore works even for an agent that has no `bash` tool.